Volunteers at a food bank use an assistant connected to a remote shift-roster server. The developer wants every new chat to start from the same known tools, with the delete tool switched off.

The MCP connector (beta) in the Messages API lets you pin the tool list of a Model Context Protocol (MCP) server, using the `mcp-client-2026-09-15` or `mcp-client-2026-11-21` header. Take the `tools` array from an `mcp_tool_listing` block, where a response records a server's tools, and copy it into the `tools` field of that server's `mcp_toolset`:

```json
{
  "type": "mcp_toolset",
  "mcp_server_name": "roster-mcp",
  "configs": { "delete_shift": { "enabled": false } },
  "tools": [
    {
      "name": "delete_shift",
      "description": "Deletes a shift.",
      "input_schema": {
        "type": "object",
        "properties": { "shift_id": { "type": "string" } },
        "required": ["shift_id"]
      }
    }
  ]
}
```

The example shows one entry, and the real list would hold them all. The API no longer asks the server, the toolset contains exactly the copied entries with `default_config` and `configs` applied, and the response has no listing block for that server.